**`session.files_synced` has no SDK type**

`session.files_synced` is one of the file events of a self-hosted Claude Managed Agents server. These events are in preview and subject to change, and they require `self-hosted-files-2026-12-09` in the `anthropic-beta` header. The SDK defines no type for this event, so Python code names it as a string inside a plain list:

```python
# The SDK has no type for session.files_synced
event_types: list = ["user.tool_result", "session.files_synced"]
```

That list becomes the `types` argument when listing a session's events.